A platform engineer routes all of her company's model traffic through a custom gateway that her team runs. After pointing Claude Desktop on third-party (3P) at it, she needs to know whether colleagues will be able to look things up on the web.

That depends on the gateway, because Web Search is a server-side tool executed on the inference side. With a gateway as the provider, Web Search is available if the gateway does one of three things: implements Anthropic's `web_search` server tool, passes that tool through to a provider that implements it, or runs the search itself.

Gateway-side search suits a custom gateway that is already running. She sets it up in the gateway's own configuration, and results come from whatever backend the gateway is wired to. If the gateway does none of the three, the built-in `websearch` server in `managedMcpServers` works on any provider.